**Organization-wide skills: who can add or remove them**

Organization-wide skills, meaning skills provisioned for everyone in a Claude Team or Enterprise organization, can be added or removed only by owners. An individual user has no way to delete a provisioned skill. What a user can do is toggle the skill off for their own use, which leaves the decision about keeping it in the organization with the owners.